A student finishing a class project has filled in codecs, frame rates and languages for other meeting streams and asks what settings typed in-meeting messages need. In the example complete RTMS configuration of the Zoom plugin, a partner-built plugin in Anthropic's knowledge-work-plugins repository, the `chat` block of `mediaParams` has a single field:

```javascript
chat: {
  content_type: 5   // TEXT
}
```

The value 5 stands for `MEDIA_CONTENT_TYPE_TEXT`. Chat messages are JSON text, and the transcript stream is too, so the `transcript` block in the same example also uses `content_type: 5`. The transcript block adds two language settings, `src_language: 9` and `enable_lid: false`, while the example chat block contains `content_type: 5` and nothing else. Messages then arrive through the `chat` event on `RTMSManager`.